**Zero data retention (ZDR) eligibility and Claude Opus 5.6**

ZDR, short for zero data retention, is the one exception to the retention rule on Claude Opus 5.6. An organization eligible to use the model with ZDR is exempt; every other organization needs 30-day data retention. Requests that fall short get a 400 error from the Claude API. On Claude Models on Google Cloud (Google managed), the response is a 403 error until data sharing is turned on. Claude Opus 5.5 carries no retention requirement of this kind. Anyone on Legacy ZDR or a cloud platform should find out whether retention must be turned on before changing models.